**Commerce agents and the single-loop architecture**

A commerce agent, in the definition given by Anthropic's "A guide to the anatomy of effective commerce agents" (September 2, 2026), is an agent that simplifies buying and selling across an online catalog. Agents that face consumers search, compare, substitute and assemble the order, which might be a retail cart, a travel itinerary, a mobile plan change or seats held for a show. Agents that face the business answer questions about sales, run promotions and campaigns, and manage inventory and pricing.

The guide's core design is one model in a standard agent loop. Until the goal is accomplished, the model reasons about it, explores context, acts through tools, picks up procedures through skills, asks clarifying questions and observes what happens. The design has neither an intent router that segments the conversation up front nor a group of domain-specific agents at the back.

Because such an agent covers many categories and intents, one subagent per domain is a tempting design. The guide calls it suboptimal in practice, because a commerce conversation is a single, tightly coupled session that spans multiple intents and turns. In a subagent design the orchestrator, the agent directing the others, holds the cart or staged changes, the user's preferences and the conversation history. Each handoff to a subagent is "state-lossy": it often lowers the quality of the subagent's answer and therefore of the overall answer, it can cost several times the tokens, and it adds seconds of latency.

A second problem is that the domains rarely separate cleanly. A returns flow might draw on the order history, the current cart and the product catalog, so a subagent-per-domain design has to duplicate that access everywhere or hand off in the middle of the task.